# Chaining Workflows on the Claude API

A chaining workflow is a pattern for applications built with the Claude API. The developer takes one large, complex task and divides it into smaller subtasks that run one after another. Each subtask is a focused step that builds on the steps before it, and no single request asks Claude to do the whole job.

## Why several prompts can beat one

All the instructions for a job could be merged into a single prompt, so the case for splitting them needs explaining. The main benefit is focus. A request that contains one specific task lets Claude concentrate on doing that task well. A request that contains everything makes Claude juggle several requirements at the same moment. This is why chaining matters most in two situations: the task is complex, or the prompt has grown long and Claude struggles to handle it consistently.

## The shape of work that fits

Chaining suits subtasks that are non-parallelizable, meaning they cannot run side by side because a later step depends on an earlier one. Researching a topic is an example, since the topic has to be selected first. Writing a script from that research has to wait in turn. The order of the chain follows these dependencies.

## The cost

Designing several steps can look like more effort than writing one prompt. The results are often better than those from a prompt crammed with every instruction, although not every task needs the treatment. The skill to develop is recognizing when a task is complex enough to gain from being broken into focused, sequential steps.